**`ANTHROPIC_DEFAULT_OPUS_MODEL` and `ANTHROPIC_DEFAULT_SONNET_MODEL` for gateway sessions**

`ANTHROPIC_DEFAULT_OPUS_MODEL` and `ANTHROPIC_DEFAULT_SONNET_MODEL` pin the Opus and Sonnet versions that Claude Code developers use through a Claude apps gateway. An administrator sets them under `env` in the developers' managed settings. They serve two purposes: holding developers on specific versions, and using custom model IDs. The following settings fix the versions at Opus 4.7 and Sonnet 4.6:

```json
{
  "env": {
    "ANTHROPIC_DEFAULT_OPUS_MODEL": "claude-opus-4-7",
    "ANTHROPIC_DEFAULT_SONNET_MODEL": "claude-sonnet-4-6"
  }
}
```